**I have fullscreen turned on in my Claude Code settings, yet inside tmux `-CC` I still get the old-style display. Did my config break?**

Your config is probably fine, because this is expected behavior. In two environments, tmux `-CC` and SSH connections to Windows, Claude Code stays on the classic main-screen renderer. The `tui` setting, which normally chooses between `"default"` and `"fullscreen"`, isn't what unlocks fullscreen there. The way to get the fullscreen renderer, the flicker-free alt-screen one with virtualized scrollback, is to set the environment variable `CLAUDE_CODE_NO_FLICKER=1` for the session. Make sure `CLAUDE_CODE_DISABLE_ALTERNATE_SCREEN=1` isn't set alongside it, since Claude Code turns fullscreen off when both variables are present.